"Model Context Protocol" is a section of the Claude Academy course "Claude on Google Cloud" that presents MCP as the protocol for building modular AI applications. Learners create custom tools, resources and prompt templates, implement MCP servers and clients, and handle the full integration lifecycle. The section's project calls the Claude API directly, so a Claude API key is needed alongside the Google Cloud account.